If you're a member on a Team or Enterprise plan and can't add the connector that a Claude plugin includes, the step belongs to an Owner, who adds plugin connectors organization-wide. Ask an Owner to add it, then connect it using your own account. People on Free, Pro, Max or Ultra have a different experience with these bundled connectors: adding the plugin may connect them right away, or Claude may prompt for a sign-in.